# Troubleshooting: Access Transparency events are missing or unreadable

Access Transparency events record views of your covered content by Anthropic personnel. They appear as `anthropic_access` activities in the Compliance API Activity Feed. These are common reasons you might not see them.

**The Compliance API is off.** You can read events only while it is on. Recording continues regardless, so nothing is lost by the switch being off: once the Compliance API is back on, the Activity Feed returns those events.

**Your Admin API key is too old.** The feed accepts a Compliance Access Key or an Admin API key, but an Admin API key made before the Compliance API was enabled has no read access to it. Create a new one now that the API is on.

**You are on Claude Platform on AWS and the toggle or the feed is denied.** Enter the Claude Console from the AWS Console with the Admin role, then enable the **Compliance API** toggle at https://platform.claude.com/data-controls/compliance. The toggle needs `UpdateComplianceSettings` in your IAM policy, and reading the feed needs `ListComplianceActivities`. Both come with the `AnthropicFullAccess` policy.

**You assumed an existing key enabled the feature.** An organization that already has a customer-managed encryption key (CMEK) attached may still have Access Transparency off. Ask your Anthropic account representative to check.

**You assumed approval enabled the feature.** The Access Transparency approval needed before attaching a CMEK comes with Enterprise Frontier Safeguards and Enterprise Data Controls, or on request through the account representative. Holding it does not by itself turn Access Transparency on.

**The key belongs to a sibling organization.** When another organization under your parent organization attaches a CMEK, yours is not enabled as a result.